**A company plugin I never installed is already there in my Claude Cowork. Why, and am I stuck with it?**

Whoever owns your organization's private marketplace, the catalog of company-approved plugins that an admin manages, can publish a plugin so that it arrives already installed. If they chose "Installed by default," the plugin is installed for everyone in the organization, and you can turn it off.

The exception is a plugin published as "Required," which is also installed for you but stays on. So the answer depends on which of those two options was selected. In both cases you can use the plugin but can't edit it, since updates come from its maintainer.